# Side by side: what `404` can mean in the Claude Tag API

One status covers several unrelated situations in the Claude Tag API, a beta available only to Claude Enterprise organizations. The table compares them by how far the failure reaches and what resolves it.

| Situation | What fails | Resolution |
| --- | --- | --- |
| Beta header missing | Every endpoint | Send `anthropic-beta: experimental-claude-tag-2026-10-21` |
| API not enabled for the organization | Every endpoint | Check that it is a Claude Enterprise organization |
| ID not found, or not your organization's | The request that names it | Correct the ID |
| ID of a Slack Enterprise Grid workspace that isn't set up yet | The request that names it | Recognize that the workspace isn't set up yet |
| Stored channel or workspace ID | The request that names it | Look up the current ID |
| Set Up Slack Channel request | That setup | Check the conditions in Slack |
| `DELETE` resent after a `503` | The resend | Treat the resource as gone, after one check for credentials |

Three rows need more detail.

A stored ID stops working when the channel or workspace was removed or received another ID. Find a workspace in your workspace list, and find a channel by Slack's own IDs. If listing workspaces fails too, keep the stored ID, which might still be valid.

Setup requires a channel that is in the workspace, isn't archived and is visible to Claude's Slack app, in a workspace that has the app installed. When the organization owns the workspace through an Enterprise Grid, the app belongs on the Grid.

A credential in a Claude Tag Bundle gets another ID when a person replaces its secret in claude.ai. Before concluding that a delete worked, list the Bundle's credentials and search for a matching name and hosts.